**Q: I've worked with traditional AI in customer support for years and it often does the job. Why did the Amazon Q in Connect team want something more?**

Anthropic's case study on Amazon Q in Connect agrees that traditional AI works well for certain scenarios. The gap lies in more complex interactions, those involving language nuances and ambiguous questions, which can benefit from more sophisticated AI capabilities. Such capabilities allow organizations to better support both their agents and their customers when needed. According to the case study, the team therefore needed a more sophisticated solution that could do two jobs: assist customer service agents and serve customers directly. Amazon Connect uses Claude to power Amazon Q in Connect, its AI-driven customer service assistant, for both of those groups.